The Compliance API local session endpoints gained a new kind of transcript on September 18, 2026: Claude in Chrome sessions. These sessions carry the `product_surface` value `claude_in_chrome`. The addition was released in beta for Claude Enterprise organizations. It needed no new credential, since access used the existing Compliance Access Key and the `read:compliance_user_data` scope.